No Claude Managed Agents outcome (beta) can be defined without a rubric. The rubric is a markdown document that lays out scoring one criterion at a time, and it is what the grader, the automatic evaluator of the agent's artifact, measures against. Each criterion gets scored independently of the others, so each needs to be explicit and gradeable by itself. "The CSV contains a price column with numeric values" meets that standard. "The data looks good" does not, and vague lines of that kind produce noisy evaluations.